A junior quantitative analyst compares trade messages from several feeds and spots a striking rhythm in their timing. Before presenting it, she wants to know whether the rhythm could be an artifact of her own processing.

It could. Optiver, a global trading firm, has a market-data evaluation that gives models trade messages from several data feeds and asks which are worth combining. The messages carry nanosecond timestamps that must be analyzed without losing precision. Humans and models alike often convert those timestamps to standard floating-point data types, which rounds them and distorts the downstream analysis with a timing pattern that isn't real. Anthropic's article "How to evaluate new models: four best practices from six teams" describes this pitfall. Her next step is to look at the original timestamps and repeat the comparison at full precision.